Direct donations of $4M went from Anthropic to open-source security organizations, as one of four kinds of open-source support the company listed in August 2026. The others were credits for the open-source security foundations taking part in the program, help with scanning and patching widely used projects, and backing for coordinated vulnerability-fixing efforts such as Akrites and Gold Eagle. Anthropic delivered this support through Project Glasswing, its program for organizations securing the world's most critical software.